Migration of a personal Claude account into a Team or Enterprise organization carries over chats, the artifacts inside those chats, uploaded files and attachments, and your instructions for Claude. It also brings project sync configurations, meaning the record of which Drive folders and repositories a project syncs. Chats that are too large to move are an exception and stay behind. The final screen before confirming reports how many of them there are, and the remaining chats move as usual.